So that a second CAD connector could be added later with no contract change, the variant manifest in the Claude for Manufacturing plugin carries a `cad_backend` field recording which backend was used. The skill that writes it, design-space-explore, has just one implementation, Fusion, sitting behind a single interface. Both that interface and the connector behaviors that break a naive script are documented in `reference/cad-adapter.md`.